**I'm weighing the session tool runner for a Claude Managed Agents project in TypeScript. Which jobs does it take over, and which stay mine?**

The runner, created with `client.beta.sessions.events.toolRunner` in the beta part of `@anthropic-ai/sdk`, does three things: it runs the custom tool calls that are allowed, sends their results to the session, and reconnects.

Two jobs stay with you. It does not send tool confirmations, so a paused call still needs a `user.tool_confirmation` from your code. It also does not show you the agent's messages, so reading `agent.message` events remains your work. For those reasons the runner goes beside your own event loop and does not replace it. Install the latest SDK first, because an older runner can run a call that was denied.